**How do we figure out which chores are worth automating with Claude Code? I lead platform engineering and don't want to guess.**

Have your pilot users ask the people doing the work. Anthropic's guide "Scaling agentic coding across your organization" tasks the pilot group with identifying repetitive coding workflows that Claude Code can automate, by engaging with development teams, DevOps engineers and technical leads across the organization to understand their pain points. The guide's examples of such workflows are boilerplate code generation, test suite creation, documentation updates, code refactoring tasks, API client generation, dependency updates and routine bug fixes that consume significant developer time.